A task can appear finished too soon when a Claude API request declares more tools than the loop answers. Consider this Python `tools` array:

```python
tools=[
    {"type": "computer_toolset_20260801"},
    {"type": "text_editor_20250728", "name": "str_replace_based_edit_tool"},
    {"type": "bash_20250124", "name": "bash"},
]
```

If Claude's turn contains only a `bash` call, Anthropic's sample computer use loop answers nothing and treats the turn as complete. The fix is to dispatch bash and text editor `tool_use` blocks in the same pass as the desktop actions. The cause is the sample's helper, `process_tool_calls`, which was written for a `tools` array holding just the computer use toolset and answers only its member calls.